# Worked example: testing a new bonus rule on an ad that was already reviewed

This example uses the Python pipeline from the Claude Cookbook guide "Content policy enforcement with Claude," with its synthetic data. `extract_fields` calls Claude to produce typed fields, and `evaluate` runs the rule engine, which makes no model call.

A policy addition says that sign-up bonuses above $1000 are flagged for review and blocked outright in New Jersey. It is appended as a new ruleset version, `active_v2`, and the old version stays untouched. The addition brings a model-judged field, `signup_bonus_over_1000`, which the earlier extraction of a $1,500-bonus sportsbook ad did not contain. The ad must therefore be re-extracted first.

```python
fields_v2 = extract_fields(submission, schema, active_v2["derived_fields"], image_path=img_path)
print(
    evaluate(
        active_v2["rules"],
        fields_v2,
        {"country": "US", "state": "NJ", "channel": "display", "advertiser_tier": "managed"},
    ).explain()
)
```

Three rules fire: the flag rule `3.1b_text_coverage_medium` and the block rules `5.1_nj_gambling_helpline` and `custom_signup_bonus_over_1000_nj_block`. The decision is `BLOCK`. That matches the guide's evaluation run, where samples that fired both flag and block rules were blocked and samples that fired nothing were approved.

Changing the context dictionary answers a what-if question for free, because `fields_v2` is reused and only the engine runs. Outside New Jersey the block rule for bonuses is out of scope and `custom_signup_bonus_over_1000_review` flags instead.

The same mechanism scales to history. If each review stored its content, extracted fields, ruleset version, context, verdict and trace, the stored fields and contexts can be passed to `evaluate` with a proposed ruleset before it is adopted. Those records also explain an old verdict to an auditor months afterward.